The head of a recruiting team wants to know what people who already use a meeting assistant say they gain from it, since her recruiters lose much of the day to writing up calls. Customers of Circleback, which is built on Claude, reported saving hours daily and redirecting that time to higher-impact work, according to Anthropic's case study. Co-founder Kevin Jacyna described two benefits: "We're giving customers time back for high-leverage tasks, giving them peace of mind knowing that details from calls can be easily found and referenced." The hours saved are what customers reported, and the explanation about time and peace of mind is the co-founder's.